When debugging a failed join in the Zoom Video SDK, not every returned code signals a failure. The Zoom plugin for Claude, in its Video SDK troubleshooting reference, advises checking the SDK enum values to learn what a code means. The case it singles out is error code 0, which according to the reference often indicates success.